**How `404` and `500` rejections of the Auto mode review surface**

When an LLM gateway or its provider turns down a request asking for the provider's Auto mode review, the status code decides what Claude Desktop on third-party (3P) displays. A `500` that includes a `request-id` header makes the session retry for roughly three minutes. A task then shows `Claude is temporarily unavailable. Try again in a moment.` and Code shows `Server error`. For a `404`, a task shows `This model isn’t available`, while the Code tab's wording is `Model isn’t available`.